**Where do I see how much each cost code spent in Claude, and can I get it into a spreadsheet?**

On Claude Enterprise plans, go to Organization settings > Spend > Usage > Spend by tag. You need to be a Primary Owner, an Owner, or hold a custom role with Analytics view and Billing view access. Open the "Group by" menu and select your tag, which is the category you report on, such as `cost_code`. Every value of that tag is then listed with its split between projects on one side and chats and sessions on the other. The "Period" and "Product" menus narrow the results, and "Export CSV" downloads them. The data runs through the end of yesterday in UTC, so today's usage isn't there yet.